**Q: My assumption is that moving to `spawnSandboxed()` for srt's MXC backend means losing per-command network lists and knowing which command caused a violation. Correct?**

No, both carry over. In the MXC backend of the Anthropic Sandbox Runtime (srt) on Windows, `spawnSandboxed()` takes the same `commandId` and `commandText` as the options of `wrapWithSandboxArgv()`. Per-command network lists and violation attribution therefore work as they do on the other backends.

Be ready for one kind of error on each call. Every `spawnSandboxed()` call first checks its own policy with MXC's probe, and it throws `backend_unsupported` if the host cannot enforce all of that policy. Nothing falls back to a weaker policy or to srt-win, the default Windows backend.